# Offboarding runbook: removing a person from a Claude Desktop 3P deployment

This runbook applies to organizations that manage Claude Desktop 3P with the Enterprise Admin Console. Two kinds of access are involved. The Claude sign-in lets the app download the organization's configuration from Anthropic, while model requests go to the organization's inference provider.

**Step 1. Remove the user from the organization.** Anthropic revokes their Claude Desktop sign-in to that organization. If their app is open at that moment, it isn't interrupted.

**Step 2. End their access at your inference provider or identity provider.** Step 1 leaves provider access in place, so an app that is still running can go on sending model requests. Ending access at the provider or identity provider is what stops them.

**Step 3. Tell the person what the next launch looks like.** The app won't be able to download your configuration. Two routes lead back to standard Claude Desktop: **Return to Claude.ai sign-in**, or **Restart** when a **Restart required** prompt appears.

**Step 4. Check for an account block.** If the person's device blocks other accounts, the block outlasts the removal. The device keeps it until the block ends or someone removes it.

**When the user does the leaving.** Someone who wants to leave the organization's configuration on their own chooses **Log out** from the account menu in Claude Desktop.